**Seeing which Office accounts hold add-in data**

Claude Office add-in history on Windows is stored per signed-in Office account, so history that seems missing may sit in another account's folder. Finding out which account folders are present on a PC does not require making an export. A labelled list of them comes from the claude-for-msft-365-install plugin's export script, `export-addin-data.ps1`, when it is started with nothing after its name:

```powershell
.\scripts\export-addin-data.ps1
```